An `org:admin` federation rule, created in the Claude Console, is what a Workload Identity Federation profile needs before the Anthropic Terraform provider can manage organization resources with it on the Claude API. The scope alone doesn't suffice: the rule must also target a service account whose `organization_role` is `admin`, since the default role, `developer`, isn't enough. Even then, the profile works within the documented permissions and constraints for federation.